`infringement-triage`, a skill in the ip-legal plugin of Anthropic's claude-for-legal repository, spells out what Claude should examine for three trademark confusion factors. Strength of the senior mark is graded as fanciful, arbitrary, suggestive, descriptive with secondary meaning, or generic. Intent is sought in evidence of copying, knock-off trade dress or a near-miss mark. Actual confusion is sought in any evidence, such as surveys, misdirected inquiries or social media.